**Which server and which tool are asking?**

To tell a person what lies behind an elicitation (an MCP server's request for them to act) in beta Managed Agents on Amazon Bedrock, you may want both the server and the tool. The tool's name sits on the `agent.mcp_tool_use` event of the paused call; check the child thread's stream if a child made the call, because the primary stream may lack it. The `agent.mcp_elicitation` event points to that event through `mcp_tool_use_id`. The server, an entry in the calling agent's `mcp_servers`, is given by `mcp_server_name`.